A pet-supply store's chat widget has a "quick reply" toggle that turns Claude's thinking off. Ever since the developer added a rule for handling outdated reasoning to all requests, flipping the toggle produces a 400 error, even in brand-new chats. Trying another model didn't help.

The rule is `thinking.block_binding.prefix_mismatch_behavior`, available with the beta header `thinking-binding-controls-2026-08-01`. It tells the Claude API what to do when a thinking block fails the prefix check, which compares `system`, `tools`, and earlier messages against what came before the block originally. The setting can't be combined with thinking off. When thinking is `"disabled"` or `"between_tools"`, sending it returns a 400 error on every model, so switching models changes nothing. The fix is to leave `prefix_mismatch_behavior` out of quick-reply requests and include it only when thinking is on, for example with `"type": "adaptive"`.